**Do `scope` and `source` in Anthropic's effective spend limits data source have different shapes? I assumed they'd need separate handling in my Terraform.**

They have the same shape. In the `anthropic_effective_spend_limits` data source of the Anthropic Terraform provider, which is in public beta, each entry in the read-only `items` list carries a `scope` attribute and a `source` attribute. Both are read-only, and both nest an identical set of seven variants: `organization`, `organization_service`, `rbac_group`, `seat_tier`, `usage_tier`, `user` and `workspace`. Logic that walks the variants of `items.scope` can therefore use the same seven names on `items.source`. Because the provider is pre-release software, Anthropic warns that breaking changes may require updates to your configuration.